**What does the raw HTTP request look like when an EKS projected token gets traded for a Claude API access token? I want to run it myself with curl.**

It is one JSON POST to `https://api.anthropic.com/v1/oauth/token`. Run it inside the pod, where the Workload Identity Federation (WIF) environment variables are set. The `assertion` field carries the contents of the projected service-account token file, and the four ID fields name your federation rule, organization, service account and workspace:

```bash
JWT=$(cat "$ANTHROPIC_IDENTITY_TOKEN_FILE")

curl -sS https://api.anthropic.com/v1/oauth/token \
  -H "content-type: application/json" \
  -d @- <<JSON
{
  "grant_type": "urn:ietf:params:oauth:grant-type:jwt-bearer",
  "assertion": "$JWT",
  "federation_rule_id": "$ANTHROPIC_FEDERATION_RULE_ID",
  "organization_id": "$ANTHROPIC_ORGANIZATION_ID",
  "service_account_id": "$ANTHROPIC_SERVICE_ACCOUNT_ID",
  "workspace_id": "$ANTHROPIC_WORKSPACE_ID"
}
JSON
```

Success returns an `access_token` and `expires_in`. If you get a `401` `authentication_error` instead, look up the deny reason on the authentication history page in the Claude Console.